**Advisor configuration in Claude Managed Agents**

The advisor in Claude Managed Agents (CMA) is a model that a session can consult for advice. It is configured on the agent, as the `advisor` member of the `multiagent` block, with the value `{"type": "enabled", "model": ...}`:

```json
{"multiagent": {"advisor": {"type": "enabled", "model": "<advisor model>"}}}
```

This differs from the beta advisor tool of the Claude API, which is declared in a request's `tools`. CMA uses no tool definition for its advisor.